A public link to a Claude chat has no way to be limited to specific people. Sending it privately to a single person keeps it from landing in search results on its own, but the link is still public: whoever has it can forward it or post it. This holds on the plans that offer public links, which are Free, Pro, Max, and Ultra.